**Sharing custom content in a session**

Of the four kinds of custom data that the Zoom plugin lists for injection in the Zoom Video SDK for Linux, three are session-context fields: `virtualAudioMic` for mic audio, `externalVideoSource` for video and `virtualAudioSpeaker` for the virtual speaker. A custom share takes another route. The app passes its share source object to the share helper, using the method `startSharingExternalSource`.

```cpp
sdk->getShareHelper()->startSharingExternalSource(source);
```